**I thought prompt caching in Claude Code was all or nothing. Can I disable it for just one model and keep it for the others?**

You can. Claude Code has four per-model environment variables, each activated by setting it to `1`:

- `DISABLE_PROMPT_CACHING_FABLE` covers Fable models.
- `DISABLE_PROMPT_CACHING_HAIKU` covers the default Haiku model, wherever it runs.
- `DISABLE_PROMPT_CACHING_OPUS` covers the default Opus model.
- `DISABLE_PROMPT_CACHING_SONNET` covers the default Sonnet model.

Note the difference in scope: the Haiku, Opus and Sonnet variables apply to the default model of that family, while the Fable one applies to Fable models. Make sure `DISABLE_PROMPT_CACHING` isn't also set to `1`, because it disables caching for all models and takes precedence over these per-model settings.